Where a file lives suggests how to send it to the Claude Messages API for citation. Bytes read from disk can be encoded as base64 and embedded in the request. A file on the web can be named by its URL. One already uploaded to the Files API can be referenced by `file_id`. These three routes are the input options for the PDF document type in the citations feature.